The 1-hour cache and the 5-minute cache are the two durations in Claude prompt caching, and the longer lifetime has the higher write price. Writing to the 1-hour cache costs 2x the model's base input price and saves money after two reads. Writing to the 5-minute cache costs 1.25x and saves money after one read. On Claude Opus 5.6, with $4 base input, that is $8 versus $5 per million tokens. A read has the same duration as the preceding write.